Several teams at Ingrid's company set up their own groups of machines to run Claude Code sessions, and she tracks them by asking around in chat. As infrastructure lead, she wants a list drawn from records.

These groups are self-hosted runner pools, and the Compliance API activity feed logs their creation. A `claude_code_runner_pool_created` activity is recorded when a self-hosted runner pool for Claude Code is created:

```
GET /v1/compliance/activities?activity_types[]=claude_code_runner_pool_created
```

Every entry carries two pool fields. `runner_pool_id` identifies the new pool and looks like "ccpool_01HX...". `display_name` is the display name the pool was created with, so it reflects the name at creation. The `actor` field shows who performed the action. To collect the full list, Ingrid keeps paging until `has_more` is `false`, since a page can hold fewer than `limit` activities while more remain.